**I found a `fallback_message` entry in `usage.iterations`. What's my next request on the message thread supposed to look like?**

That entry says a fallback model wrote the response, so a Claude API message thread (beta) can't continue from it. Your next request is a new create request, with `"thread": {"type": "create"}`, carrying the full conversation: the earlier turns, the fallback model's response, and your next message. Keep the `server-side-fallback-2026-07-01` beta header on it.

Check the new response the same way. Handle a `stop_reason` of `"refusal"` or `"schema_enforcement_failed"` first, then look in `usage.iterations` again. Once a response carries no `fallback_message` entry, you can go back to continue requests, using that response's `id` as `previous_message_id`.